A fitness studio's booking chatbot has a lengthy system prompt covering class types and instructor bios. The developer wants to tag that prompt itself for reuse, but it is a bare string and there is nowhere to attach a setting to it.

To cache a system prompt manually in the Claude API, change its shape. The TypeScript SDK accepts `system` as an array of text blocks, and a block can carry `cache_control`, the marker for prompt caching:

```typescript
const response = await client.messages.create({
  model: "claude-opus-5-6",
  max_tokens: 16000,
  system: [
    {
      type: "text",
      text: "You are an expert on this large document...",
      cache_control: { type: "ephemeral" },
    },
  ],
  messages: [{ role: "user", content: "Which classes suit beginners?" }],
});
```

The studio's own prompt goes in `text`. With no `ttl` given, the entry has the default time-to-live of 5 minutes.